For a trade fair, a developer at an e-scooter parts distributor plans to print a QR code leading to a price sheet and slide deck that Claude built. Colleagues open both without trouble, yet she finds no way to make them open to visitors.

That limit comes with customer-managed encryption keys (CMEK), the Claude Enterprise setup in which the organization's own key encrypts its data. Under CMEK, artifacts can be shared within the organization but not publicly, so the QR code can't rely on a public artifact link.

The artifact content itself is encrypted with the distributor's key, both in conversations and in the **Artifacts** tab. That covers Claude Design, Claude Slides, Claude Docs, Claude Data, Claude Motion, Claude Sheets, Claude Whiteboards, and design systems, which are in beta.